**Q: What do CRITICAL, HIGH, MEDIUM and LOW actually mean in a Claude Security plugin report?**

The Claude Security plugin for Claude Code defines the four levels in `report-spec.md`, the spec that governs `CLAUDE-SECURITY-RESULTS.md`. Severity there measures exploitability and impact. It does not measure how confident the scan is that a bug exists.

- **CRITICAL:** severe impact with nothing in the attacker's way.
- **HIGH:** severe impact behind one real hurdle.
- **MEDIUM:** bounded impact, or serious impact behind several conditions.
- **LOW:** limited impact and demanding exploitation.

Each rating therefore combines how much damage an attacker can do with what stands in the way. Uncertainty about a finding is recorded separately, in its `confidence` field.